Flag columns like `is_fraud`, `is_internal` and `is_test`, excluded values like `status = 'deleted'`, and WHERE clauses that belong in every query all show which rows a company keeps out of its analysis. Claude is instructed to listen for them after asking an analyst what must always be filtered, such as test data, fraud or internal users. The data-context-extractor skill in Anthropic's anthropics/knowledge-work-plugins repository calls this question Data Hygiene.